**The `content_scan` gate**

`content_scan` on a waiting Claude Enterprise plugin version (one stored but held for its scan) acts as a gate while content scanning is on. The version is served only when the scan reads `completed` with `pass` or `warn`, for example:

```json
"content_scan": { "status": "completed", "assessment": "pass", "reason": null }
```

It then normally goes live with nobody selecting it. The gate may never open: the scan can fail, or an upload can cancel the wait. For that reason, Plugins API clients should not poll until `served_version_id` equals `latest_version_id`.